Porting a Claude Fable 5.2 fast mode request from Google Cloud to Microsoft Foundry changes how the mode is selected. On Claude Models on Google Cloud, whether Anthropic managed or Google managed (where Google Cloud sets prices), the request includes `speed: "fast"`. On Claude in Microsoft Foundry, leave `speed` out. Fast mode there is supported for deployments hosted on Anthropic, and the request targets a deployment of the model ID `claude-fable-5-2-fast`.